**Decision guide: planning a long-running research assistant on Claude Sonnet 5.6**

Three choices made before the first Claude API request decide whether a long session keeps working. Claude Sonnet 5.6 has preserved thinking, so its earlier thinking is subject to the prefix check: if the content that came before a thinking block changes, the block can become invalid and the request can get a 400 error.

**Can an attached file change behind its URL?**
A link to a report that is regenerated every hour can. For files sent by URL, the API compares the fetched bytes, so new content at the same address is a change. Send such a file as a `file_id` or as base64, and do so from the first request.

**Will your own code summarize or cut older turns?**
If so, expect the thinking in every turn you keep to fail the check, since the messages it came after have been taken out. There are two ways to handle it:

| Option | What you do |
|---|---|
| Remove | Take the thinking out of the kept turns yourself |
| Drop | Send `"drop_block"` |

With either one, Claude Sonnet 5.6 still reads the kept turn, only without its thinking.

**Does your traffic pass through a gateway that allows only known fields?**
Then the second option depends on the gateway's configuration. Its list must include `thinking.block_binding`, and the `anthropic-beta` header must be allowed to carry the `thinking-binding-controls-2026-08-01` beta. Without both entries, users of that gateway can't choose `"drop_block"`, which leaves removing the thinking in your own code.